`inferenceGatewayAutoModeServerChecks` (Server-side Auto mode checks) in Claude Desktop on 3P places requirements on the gateway. The gateway must forward the `anthropic-beta` value and `safeguards` (session details such as rules and folder paths) unchanged, and it must return `safeguard_results` and tool-use IDs unchanged. When the built-in check of risky actions is absent, a result that gets dropped can block actions that are safe. If messages fail, an administrator should turn off this key and the Allow Auto mode setting, then have users restart.